**My team lead asked for a quick rundown of what Claude can do on Bedrock through InvokeModel or Converse. What should go on the slide?**

These are among the supported feature highlights for Claude on Amazon Bedrock's `bedrock-runtime` endpoint, which serves those two APIs:

- The Messages API
- Thinking
- Structured outputs
- Citations
- Tool use, including the Bash tool, Computer use tool, Memory tool, and Text editor tool

Add one caveat to the slide: support for tool use doesn't extend to server-side tools. Code execution, web search, web fetch, and the advisor tool aren't supported on this endpoint. The highlights aren't exhaustive either. For any other feature, read the Availability section on its page and look for "Amazon Bedrock (`bedrock-runtime`)".